**Layering primitives in the Claude Agent SDK**

An agent built with the Claude Agent SDK gains abilities through *primitives*, the SDK's building blocks. The guided demo in Anthropic's Agent SDK workshop, written in Python, teaches this by holding one task constant, a briefing on a fictional company, and adding primitives in order. Tools come first and let the agent look things up. Sub-agents follow and let it delegate research and fact-checking. Hooks paired with a persistence tool come last and give it memory. Every layer contributes a distinct capability, and at no stage does the developer write an agentic loop.

The layering is visible in one function. Each toggle in `config.py` corresponds to one block of `build_options()` in `agent.py`, the function that builds the agent's SDK options. With every toggle off, it returns:

```python
ClaudeAgentOptions(
    model="claude-sonnet-4-6",
    system_prompt=BASE_SYSTEM_PROMPT,
    mcp_servers={},
    allowed_tools=[],
    agents=None,
    hooks=None,
    permission_mode="bypassPermissions",
)
```

Turning on `ENABLE_TOOLS`, `ENABLE_SUBAGENTS` and `ENABLE_MEMORY` fills in the empty fields. The workshop presents these options as the whole API surface needed for production agents, which is why it recommends reading `build_options()` from top to bottom.

A command makes the result inspectable. `./workshop demo --show-prompt` prints the full system context that the SDK assembled from the config, covering the prompt, the allowed tools, the sub-agent definitions and the hooks. Running it at every stage shows exactly what the model sees and how that context grows as layers are added.

The model can be varied separately from the layers. Changing the demo's `MODEL` setting, for instance to `"claude-opus-4-6"`, and re-running puts the same configuration on a different model.